**Q: I came across something called Arfiti in the Claude marketplace. What is it, and what comes in the package?**

Arfiti is a plugin, listed at claude.com/marketplace/plugins/arfiti, that brings the Arfiti finance system into Claude. Its listing describes it as "The Arfiti finance system inside Claude" and names what it covers. There is the Arfiti connector, which links Claude to the system, and an operating guide to the system's tools. It also carries the procedures that Arfiti's own agents follow. On the finance side, the listing names financial reports, budgets and cost allocation. For companies getting started, it includes migration from another system and country setup.